Client proposals for a web build, a UX or design project, IT or cybersecurity work, CRM, software or another digital service have a dedicated component in Automations.app's proposal plugin for Claude. Within that plugin, listed in the Claude marketplace as Proposal & eSign Proposals, the component that writes them is called creative-and-digital-proposals.